**Post-upgrade review: a Go service whose file listing changed after a dependency update**

A Go service listed its Claude Files API uploads through `client.Beta.Files` and paged through them with `after_id`, `has_more` and `last_id`. A routine update moved the Anthropic Go SDK to 1.68.0, and the paging logic no longer matched what came back.

*Cause.* Go 1.68.0 is the release in which the beta namespace stopped sending the `files-api-2025-04-14` header. From that release on, `client.Beta.Files` returns the stable shapes under `Beta`-prefixed type names. A list response is therefore `{ data, next_page }`, and `before_id` and `after_id` return a 400 error. Earlier releases had types built around the `files-api-2025-04-14` shapes, which is what the service depended on.

*Short-term fix.* The team pinned the SDK to a release before 1.68.0, the right move for code that still relies on the older types and has not yet migrated.

*Long-term fix.* Ordinary calls moved to the stable namespace, `client.Files`, with `next_page` passed back as `page`. `client.Beta.Files` stays only for Files features that are in beta, with the feature's beta name given in `Betas`.

*Sibling services.* The C# service uses the same names (`client.Files`, `client.Beta.Files`, `Betas`), and its threshold is 12.44.0, so it received the same audit.

*A confusing clue.* One job kept paging correctly throughout. Its requests carried `anthropic-beta: managed-agents-2026-04-01` without `files-api-2025-04-14`. Under that header, `GET /v1/files` continues to accept `before_id` and `after_id`, provided they are not combined with `page` or `ids[]`, and includes `has_more`, `first_id` and `last_id` beside `next_page`. Everything else under that header follows the stable shapes, and later Managed Agents beta versions return the plain shape, so the job was scheduled for migration too.